An operations lead at a freight company wants Claude to summarize the previous day's driver reports. His plan is to submit them all at 7 a.m. and read the summaries at an 8 a.m. meeting, using the cheaper grouped option that a colleague mentioned.

That option is a Message Batch on the Claude API, which sends many requests together at 50% less per request. His one-hour window is risky. Most Message Batches finish within an hour, but a batch can take up to 24 hours, so the summaries might miss the meeting on some mornings. A batch is meant for cases in which the app can wait for Claude's replies. He can allow a full day by submitting reports at least 24 hours before they are needed, or he can send standard requests when the summaries must be ready at a fixed time that is close.